**How to set, answer, and remove a break reminder in Claude**

A break reminder is a gentle nudge that Claude shows after you've spent a set amount of time with it in a day. The feature is in beta on Free, Pro, Max, and Ultra plans.

**Where to start**

Open Claude on the web or Claude Desktop, since those are the places where the reminder is set. Once it is set, it applies on the web, in Claude Desktop, and in Claude Mobile.

**Set the reminder**

1. Go to Settings > Wellbeing. If you have the older Settings layout, the page is Settings > Time and focus.
2. Find Break reminders.
3. Use the dropdowns to choose how much daily time with Claude should pass before the nudge appears.

**When the reminder appears**

Claude shows the reminder when your time for the day reaches the amount you chose. You then have three choices:

- Stop using Claude.
- Snooze the reminder.
- Dismiss it and keep going.

The reminder isn't a hard lock, so it never prevents you from finishing what you were doing.

**Change it or turn it off**

Return to Settings > Wellbeing (Settings > Time and focus in the older layout) to edit the amount. To remove the break reminder altogether, clear the dropdowns.

The same settings page holds a companion control, quiet hours, which adds light friction during windows you've reserved for other things. It is removed differently: you click a selected day to deselect it, which takes quiet hours off that day.